Starting work in a Claude Managed Agents session (beta namespace, `client.beta.sessions`, in the TypeScript SDK) involves an either-or choice of opening event. If the job is one checkable deliverable to be graded against your rubric, choose `user.define_outcome`. The other option is an ordinary message, sent as `user.message`. Do not kick off with the two together: a session that begins with an outcome does not also get a kickoff message.